**A pale outline around a focused dark button**

On the dark Claude button, focus appears as a `#FAF9F5` outline with a `#141413` ring. The light one shows a `#141413` outline with a `#FFFFFF` ring. The colors switch because the outline uses `var(--claude-button-text)` and the ring uses `var(--claude-button-fill)`. Outline width, offset and ring width are 2 pixels each at any font size. In Claude Platform OAuth (beta), the rule responsible is this one:

```css
.claude-button:focus-visible { outline: 2px solid var(--claude-button-text); outline-offset: 2px; box-shadow: 0 0 0 2px var(--claude-button-fill); }
```